The Cogent case study on claude.com explains what a vulnerability investigation agent has to do: follow a chain of evidence across disparate systems without losing the thread. A vulnerability first surfaces in a scanner. The finding points to a specific software version, that version maps to a set of assets, and those assets have varying levels of exposure depending on compensating controls.